A `PreToolUse` hook that doubles backslashes should be removed from Claude Code on Windows. It hasn't been needed since 2.1.340, and it can make `rm` delete the wrong files. From Claude Code 2.1.341, Bash on Windows refuses most commands whose backslashes such a hook doubled. That version also made Bash commands on Windows ask before they write, move or delete shortcuts (`.lnk`) and system files.